Support lead Amara uses a teammate's Claude Code add-on in VS Code to escalate tickets. The teammate's note says to tap a single key to trigger the escalate control, but the key does nothing for her.

That control is a `Button` element in a Claude Code mod, a plugin whose `ui.render` hook returns the tree of elements to draw. The VS Code extension ignores several `Button` props and draws the button as if they had been left out: `hotkey`, `plain`, `autoFocus`, `action`, and `hover`. It also ignores `variant` and `role`.

In VS Code, Amara presses the button by clicking it, or by pressing Enter once it has focus. Since `autoFocus` is among the ignored props, the mod can't use it to put focus on the button there. Her teammate should update the note to describe the click or Enter route for VS Code users.